Finding out what a new Claude Managed Agents agent needs on the network takes a staging period in the openshell-policy reference (anthropics/claude-quickstarts). Agents in their NVIDIA OpenShell sandboxes are allowed to propose rules, and the `grow` reviewer service rules on every proposal. Observed use becomes a diff against the profile's `policy.yaml`, produced by `promote` and `shrink`, and a person reviews and merges that diff. The design calls this phase Discover.